**Questions and answers about Omnisend MCP**

*What is it, and where is it listed?*
Omnisend MCP is an entry in the Claude marketplace for people who do their marketing with Omnisend. Its stated purpose is to let them build, analyze and improve that marketing from Claude. The address is claude.com/marketplace/plugins/omnisend-mcp.

*What can a user ask Claude about their marketing?*
The marketplace listing offers three questions in one sentence: "Ask what's working, where customers drop off, and what to improve next." The first two concern how the marketing performs now, and the third concerns the next change to make.

*Who decides when a campaign goes out?*
The user decides. In the order that the listing describes, drafts come first, and the user reviews and edits them. After that, the user chooses when to send a campaign.

*Does the same order apply to automations?*
It does, with a different verb. Campaigns are sent and automations are activated, and in both cases the user picks the moment after reviewing and editing the draft.

*How many tools does Omnisend MCP provide, and what are they called?*
There are seven. Six have a single word after the shared `omnisend_` prefix: `omnisend_create`, `omnisend_delete`, `omnisend_query`, `omnisend_reference`, `omnisend_search` and `omnisend_update`. The seventh, `omnisend_tool_schema`, has two.